`resources` is the CreateSession array through which a GitHub repository is added to a session in Claude Managed Agents (beta):

```json
"resources": [
  {
    "type": "github_repository",
    "url": "https://github.com/owner/repo",
    "authorization_token": "ghp_...",
    "mount_path": "/workspace/repo",
    "checkout": { "type": "branch", "name": "main" }
  }
]
```

The entry must have `url` and `authorization_token`. `mount_path` is optional and defaults to `/workspace/<repo-name>`. `checkout` accepts `{type: "branch", name}` or `{type: "commit", sha}`, and omitting it gives the repository's default branch.